**The `print_sentiment_scores` tool**

`print_sentiment_scores` is a Claude API tool defined in the Claude Cookbook "Tool choice" notebook (published May 15, 2024), which runs on Claude Haiku 5.5. Its `input_schema` carries the sentiment analysis: Claude fills in three required numbers when it calls the tool.

```python
{
    "name": "print_sentiment_scores",
    "description": "Prints the sentiment scores of a given tweet or piece of text.",
    "input_schema": {
        "type": "object",
        "properties": {
            "positive_score": {
                "type": "number",
                "description": "The positive sentiment score, ranging from 0.0 to 1.0.",
            },
            "negative_score": {
                "type": "number",
                "description": "The negative sentiment score, ranging from 0.0 to 1.0.",
            },
            "neutral_score": {
                "type": "number",
                "description": "The neutral sentiment score, ranging from 0.0 to 1.0.",
            },
        },
        "required": ["positive_score", "negative_score", "neutral_score"],
    },
}
```

The 0.0 to 1.0 range is stated in each property's description.